Writing a remediation plan and carrying it out are separate roles in the On-Call Kit's made-up web-shop scenario from Anthropic: Claude drafts, and the on-call engineer acts manually. The illustration is incident INC-372, where the diagnosis closed with staged reductions of a feature flag, a timed hold of 10 minutes between steps, and a condition to abort and restore should the decline rate shift. The example calls this its first flag-ramp proposal.